**v2.1.302: the minimum for running a thread on your computer**

Version v2.1.302 is the oldest Claude Code release that can run a project thread on a computer you choose. This requirement belongs to Claude Code Projects, a public beta for Pro, Max, Ultra, Team, and Enterprise plans where Claude starts a thread per task. Where the desktop app connects the folder, that app is what to update; otherwise update Claude Code on the machine. Follow up by asking Claude to rerun the task. A computer below the minimum produces "Claude is out of date on your device".